**Getting oriented after joining a new project**

Someone who has just joined a project and needs its structure fast can ask Claude Code. The session should start in the project's root directory: `cd /path/to/project` (with the real path substituted) gets there, and `claude` launches the tool. The opening prompt is "give me an overview of this codebase". Narrower questions about particular components come next:

```text
explain the main architecture patterns used here
```

```text
what are the key data models?
```

```text
how is authentication handled?
```

This sequence is Claude Code's recipe for a quick codebase overview.